**If my Java schema class has a constraint the Claude API can't handle, will the SDK quietly adapt it for me?**

It won't. When you pass a class to `outputConfig()` for structured outputs (responses constrained to a JSON schema), the Claude Java SDK derives a schema from that class and validates it locally. Constraints that the API does not support are rejected at that step; the schema is not transformed to work around them. The helpers in TypeScript, C#, Go (where struct schemas are in beta) and PHP do transform the schema, so habits from those languages don't carry over. In Java, keep the class you hand to `.outputConfig(ContactInfo.class)` free of unsupported constraints, and remove any that the validation rejects.